**Q: We keep our Claude plugin marketplace in GitLab and want it to list plugins from other private GitLab projects. What does organization sync allow?**

On a Team or Enterprise plan, organization sync on claude.ai accepts a private plugin source of type `url` or `git-subdir` when it's on the same GitLab host as the marketplace repository, the project containing `.claude-plugin/marketplace.json`.

gitlab.com adds a second requirement: the source must sit under the same top-level group or user namespace as the marketplace repository. A private project in a different top-level group on gitlab.com doesn't qualify, even though the host matches. The access token in your GitLab configuration (a public beta feature) also has to be able to read the marketplace project and any plugin source projects on that host.